# How to keep a long TypeScript Agent SDK session moving

Two `Query` methods in the TypeScript Agent SDK help an application manage a long session: one after trimming context, and one when the turn is waiting on slow work.

## After dropping a `Read` result

If your application removes an earlier `Read` result from the conversation context and Claude will edit that file next, the Edit can fail with `File has not been read yet`. `seedReadState(path, mtime)`, in TypeScript SDK v0.2.83 or later, marks the file as already read.

1. Record the file's modification time at the moment of the read, in whole milliseconds since the epoch.
2. After dropping the result, pass the path and the recorded time.

```typescript
import { stat as statFile } from "node:fs/promises";

// At the time of the read
const stat = await statFile(path);
const mtime = Math.floor(stat.mtimeMs);

// After the Read result is dropped; q is the Query object
await q.seedReadState(path, mtime);
```

Claude Code skips the mark if the file changed on disk after that time. The promise resolves in both cases, so it doesn't confirm that the file was marked.

## When the turn is waiting

`backgroundTasks(toolUseId?)`, in TypeScript SDK v0.2.139 or later, does what Ctrl+B does in the interactive terminal: it moves the running Bash commands and subagents that the turn is waiting on to the background.

1. To move everything in the foreground, call `q.backgroundTasks()` with no argument.
2. To move only the command or subagent that one tool call started, pass that call's `toolUseId`.
3. Watch for an `SDKTaskNotificationMessage`, which Claude Code emits when the task finishes.

Claude immediately receives a running-in-the-background result for each affected call, and the turn continues. The call rejects if background tasks are disabled for the session.